**Decision guide: should this work go to a separate agent?**

Anthropic's January 23, 2026 article "Building multi-agent systems: When and how to use them" treats the division of work between agents as the most important design decision in a multi-agent architecture, and one that Anthropic has watched teams frequently get wrong, at the price of coordination overhead that cancels the design's benefits. Its recommended approach, context-centric decomposition, groups work by the context it needs and ignores what type of work it is. The test is whether the context can be truly isolated; only then should the work be split.

**Split the work when one of these holds:**

- The research paths are independent. An investigation of "market trends in Asia" and one of "market trends in Europe" share no context and can run in parallel.
- The components are separate and have clean interfaces. Frontend and backend work can proceed side by side once a well-defined API contract exists.
- The job is blackbox verification. A verifier that only runs tests and reports results has no need for implementation context.

**Keep the work in one agent when one of these holds:**

- The pieces are sequential phases of the same work. Planning, implementing and testing a single feature share too much context.
- The components are tightly coupled and require constant back-and-forth.
- The work requires shared state, so that separate agents would frequently have to synchronize their understanding.

For feature development, the guidance means that the agent building a feature should also handle its tests, because it holds the context those tests depend on. Anthropic describes dividing work along context boundaries in this way as usually effective.